Equity research support and tier-1 customer inquiries are two examples of a good first project for an AI agent at a financial institution, because each fits the description of a painful but contained problem. Core trading systems, by contrast, should be left alone at the start. That advice on selecting a pilot comes from Phase 1 of the roadmap in Anthropic's financial services guide to building autonomous AI agents, the phase devoted to proving value with a pilot.